While reviewing a teammate's code, security engineer Hana asks whether a website open in the browser could send instructions to Claude Code through a port listening on localhost. For a Claude Code channel, an MCP server that pushes events into a session, the concern is real: a web page on the same machine can reach the local HTTP port. Two checks at the top of the Bun `fetch` handler refuse such requests:

```ts
const local = /^(localhost|127\.0\.0\.1)(:\d+)?$/i.test(req.headers.get('host') ?? '')
if (!local || req.headers.has('origin')) return new Response('forbidden', { status: 403 })
```

Browsers attach `Origin` to a POST or a cross-site read, so any request carrying that header gets a 403. DNS rebinding leaves a `Host` that isn't local, so anything other than `localhost` or `127.0.0.1`, with an optional port, is also rejected. Channels are in research preview and need explicit enabling in Team and Enterprise organizations.